**Can someone give me a working curl command for removing a Slack channel from Claude Tag? I'm unsure which headers to send.**

Use this, with `$ID` set to the channel's `slch_` identifier and `$ANTHROPIC_API_KEY` set to your key:

```bash
curl https://api.anthropic.com/v1/organizations/claude_tag/slack_channels/$ID \
    -X DELETE \
    -H 'anthropic-version: 2026-10-21' \
    -H 'anthropic-beta: experimental-claude-tag-2026-10-21' \
    -H "Authorization: Bearer $ANTHROPIC_API_KEY"
```

The key travels as a Bearer token in the `Authorization` header. For this beta Claude API endpoint, `anthropic-version` and `anthropic-beta` are both listed as optional headers, and the command sends them as `2026-10-21` and `experimental-claude-tag-2026-10-21`. Set `enabled` to `false` on the channel before running it, or the request is refused with 400 while `enabled` resolves to `true`. What the removal deletes can't be restored.